With an agent ID, an environment ID and a freshly printed block of JSON on screen, a developer building a tide-table chatbot for sailors is unsure which value identifies the conversation she just started.

In Claude Managed Agents, that conversation is a session, and its identifier is the `id` in the JSON output of the `ant` CLI command `ant beta:sessions create`:

```json
{
  "id": "session_01JZCh78XvmxJjiXVy3oSi7K",
  "status": "running"
  /* ... */
}
```

That value goes into `--session-id` on the event commands. `ant beta:sessions:events send` uses it to deliver an event such as a user message, `ant beta:sessions:events list` to read events back, and `ant beta:sessions:events stream` to watch them arrive:

```bash
ant beta:sessions:events stream \
  --session-id session_01JZCh78XvmxJjiXVy3oSi7K --format jsonl
```

The agent and environment IDs are what she passed to `ant beta:sessions create` to start the session.